A developer calling Claude through Google Vertex AI in TypeScript or JavaScript may want more usage detail than a basic message example gives. The place to look is the README of the main Anthropic TypeScript SDK (`@anthropic-ai/sdk`), found in the `anthropics/anthropic-sdk-typescript` GitHub repository. That guidance applies because the Vertex library, `@anthropic-ai/vertex-sdk`, is an extension of the main SDK.